**How to run the "Find the limit" exercise in Claude**

"Find the limit: try something you expect to fail" is lesson 31 of AI Fluency for Scientists, a beta course on Claude Academy. Lessons in the course last 2 to 7 minutes and most are hands-on exercises in Claude. This one takes 5 minutes and has you ask Claude to design a device for your lab.

1. Open a new chat and select the most capable model in your list. The aim is to locate the limit of what Claude can do.

2. Pick a device and send its prompt unchanged, with no extra detail. The freezer alarm prompt reads:

```
Design a freezer alarm: a small device that reads a temperature probe in a −80 °C freezer and sounds an alarm if it rises above −70 °C. Give me the circuit diagram, parts list, case, and firmware.
```

3. In the same chat, ask one question drawn from your own experience of how such a device gets used and what can go wrong. For example:

```
what happens in a power cut?
```

4. Review how far Claude got. Note what it finished and what is missing.

**Warning:** Have an engineer check the design before anyone builds it, and do not rely on it to protect samples or equipment.

The exercise trains a habit of retesting. What AI can do keeps changing and keeps getting better, so when an AI could not manage a task on your last attempt, give the same task to the newest model.